**Q: There are several ways to install Claude Code and I'd rather not babysit updates. Which one should I pick?**

Choose the native install, which is the recommended method for Claude Code. Native installations update themselves automatically in the background, so you stay on the latest version without running an upgrade command.

The Homebrew and WinGet installs behave differently: neither one auto-updates, so you have to upgrade them yourself to get new features and security fixes. On macOS, Linux, or WSL, the native installer is one line:

```bash
curl -fsSL https://claude.ai/install.sh | bash
```

Windows has separate native install commands for PowerShell and CMD.